On-call health is one of three weekly operational metrics in Anthropic's On-Call Kit, a reference implementation in which Claude investigates alerts in a team's incident channel. The metric follows incidents and pages from one week to the next and separates business-hours activity from off-hours activity. It also counts false pages. The kit defines it in `eval/replay.md` as a measure of the system rather than of any single diagnosis.